`betas` is an optional argument, a list of strings, on the Anthropic Terraform provider's `anthropic_beta_memories` data source, which lists the memories in a memory store. Its values are sent in the `anthropic-beta` header. They are additions: the data source always sends `agent-memory-2026-07-22`, and the provider's own `betas` are sent as well.

```hcl
data "anthropic_beta_memories" "example" {
  memory_store_id = "memstore_..."
  betas           = ["..."]
}
```